Hamid added automated checks to his Claude Code add-on. Most finish instantly, but one check that processes a large sample takes about eight seconds and keeps running out of time. He has been commenting it out before each run.

The add-on is a mod, a plugin with event hooks. Its tests live in files whose names end in `.test.ts` or `.test.tsx`, and this command runs them:

```bash
claude plugin test
```

One test is limited to 5 seconds unless the test sets `timeoutMs`. The limit applies to each test, so the quick ones need no change. Hamid should restore the slow test and set `timeoutMs` on it to a value comfortably above eight seconds, such as 15000, or shrink the sample so that it finishes within 5 seconds.